**Were real tools involved when Anthropic scored the Haiku models on Claude Managed Agents, and who decided pass or fail?**

The test itself answered every tool call. The benchmark is an Anthropic-internal set of 79 scripted tasks in eight areas, including memory, multiagent and long-context work, and each task ran five times per model as a Claude Managed Agents session.

Claude Sonnet 4.6 was the grader. It graded once, and an attempt passed only when it marked every line of the task's checklist as met, so the pass rates depend on that grader. Under those rules, Claude Haiku 5.5 passed 91% to 93% of attempts across three runs on October 8 and 9, 2026, and Claude Haiku 4.5 passed 63% in a run on October 8.